# Claude Opus 5.6 inside and outside AWS GovCloud (US): a comparison

Amazon Bedrock offers Claude Opus 5.6 on different terms depending on whether the request is made in AWS GovCloud (US). Enterprise Frontier Safeguards matters in both cases, in different roles.

| Question | Outside GovCloud (US) | In GovCloud (US) |
| :--- | :--- | :--- |
| How is data handled? | 30-day retention, because this is a Covered Model, unless the account qualifies for zero data retention | Zero data retention only |
| What does eligibility for Enterprise Frontier Safeguards do? | It can qualify the customer's own use of the model for zero data retention | It is the condition for the model being available |
| What isn't required? | An Amazon S3 bucket | Setting up Enterprise Frontier Safeguards |
| Who confirms? | The AWS or Anthropic account team | The AWS account team |

Outside GovCloud, eligibility is not yet confirmation. A customer should have AWS verify that zero data retention is on for the account before relying on it. One who already has a bucket connected should also ask AWS whether it receives Claude Opus 5.6 data. Until the account is confirmed, a customer who needs zero data retention stays on Claude Opus 5.5. The Cyber Verification Program defines its own requirements.

Retention is separate from the general step of requesting Anthropic models, which happens in the AWS Console under **Bedrock > Model Access**. The set of Anthropic models on offer varies by region, and AWS's documentation on model availability by region has the latest information.